An internal tools team wants a bot that answers questions in the company's Zoom chat, and the team is split between Node.js and Python. Zoom's chat product is Team Chat, and the Zoom plugin for Claude, in Anthropic's knowledge-work-plugins repository, lists official Zoom repositories for building chatbots there in either language. On the Node.js side there are three: `node.js-chatbot` is a Node.js chatbot library, `node.js-chatbot-cli` is a chatbot command-line (CLI) tool, and `chatbot-nodejs-quickstart` is a Node.js chatbot quickstart. On the Python side, `chatbot-python-sample` is a Python chatbot with threading. All four are under the Team Chat & Chatbots heading and are hosted at github.com/zoom, so each half of the team has Zoom code to start from.